Comparing two Leiden clusters of multiome cells can be done in either modality from one trained model. In the MultiVI workflow of Anthropic's bio-research plugin (scvi-tools skill), `groupby="leiden"` names the grouping and `group1` and `group2` pick the clusters, for example `"0"` and `"1"`. ATAC differences come from `model.differential_accessibility`, while RNA differences come from `model.differential_expression`.

```python
da_results = model.differential_accessibility(groupby="leiden", group1="0", group2="1")
de_results = model.differential_expression(groupby="leiden", group1="0", group2="1")
```